**Haven't run it yet: what does someone see on screen while the research analyst sample is working on a question?**

Two things appear at once. The research analyst is the Chat SDK quickstart for Claude Managed Agents (beta), a browser chat built with Vercel's Chat SDK. As the agent works, its reply streams into the chat, and a live feed shows the tool calls it makes. A user can therefore follow both the answer taking shape and the tool activity behind it.

Both come from the managed session, the running agent instance on the server that streams events for the front end to render. Every conversation in this app is one persistent session. The code is in `managed-agents/chat-sdk` of the `anthropics/claude-quickstarts` GitHub repository.